**Q: Is the one-hour cache lifetime still a beta thing in the Go SDK? I remember it being in the same bucket as the context-1m flag.**

The two have different histories. Version 1.10.0 of the Anthropic Go SDK (anthropic-sdk-go), released on 2025-09-02, made the 1 hour TTL (time to live) cache control generally available, so it is no longer beta from that version on.

The `context-1m-2025-08-07` value was added one release earlier, in version 1.9.0 on 2025-08-12, and it was added as a beta. On 1.10.0 or later, your Go code is past both changes: the `context-1m-2025-08-07` beta from 1.9.0 and the general availability of 1 hour TTL cache control from 1.10.0.